Running an approved workflow from Claude is one of the uses described for Metal in the Claude marketplace, and its tool list includes `run_workflow`. Four more workflow tools sit alongside that one: `list_workflows` and `get_workflow`, plus `list_workflow_runs` and `get_workflow_run`. Together they make up Metal's five tools for workflows and their runs.